**A Microsoft Foundry app needs a tool it never declared**

An application calling Claude Sonnet 5.6 on Microsoft Foundry can give Claude a tool between turns by writing the tool's complete definition into a `tool_addition` block, with no `tool_reference` to an earlier declaration. The same option exists on Claude Platform on AWS, on Claude Models on Google Cloud (Anthropic managed) and on the Claude API itself. Computer use and browser use tools are exceptions during the beta, and Claude Sonnet 5 has no mid-conversation tool changes at all. The beta header that permits this, and that covers tool removals too, is `inline-tools-2026-09-15`.